An internal operations bot on the Claude API has dozens of functions, and its developer wants them loaded on demand. He loops over the entire tools array and applies the same flag to each entry. The request is rejected with:

```
At least one tool must have defer_loading=false
```

The flag is `defer_loading: true`, which declares a tool so that tool search can load it inline. The error occurs when every tool in the request carries it. Removing `defer_loading` from at least one tool resolves the error.

His loop also broke a second rule: the tool search tool itself should never be deferred. The natural correction is to skip that entry in the loop. The search tool then stays non-deferred, and the bot's other functions can keep `defer_loading: true`.